Will resending yesterday's traffic place the same orders twice? The developer of a restaurant-supply ordering agent asks this before replaying captured Claude API requests to test preserved thinking on Claude Fable 5.1, the check that ties each `thinking` block to its preceding conversation.

A replay does not run the application's own tools. The capture already holds their results, so the ordering code in the app stays idle. Server-side tools behave differently, because they execute on the API side. Web search, code execution and MCP connectors declared in the request run again if the model calls them during the replay. If this agent reaches its supplier through an MCP connector, that is the path to watch.

The replay script `drop_block_probe.py` handles the risk by setting `tool_choice` to `none` on every request that declares tools, so no tool can be called.